**Changing effort right after Claude's reply**

*If my system message does nothing except set the effort level, must it still follow a user turn?*

No. In the Claude Messages API, on models that support mid-conversation system messages, a `role: "system"` message with empty content that only sets the effort level renders nothing where it sits, so its placement rules are looser. It can follow any turn, an `assistant` turn included, and it can even be the first entry in `messages`. One constraint remains: it goes after everything you have already sent, so don't insert it earlier in the history. The freedom also ends when it sits next to another system message that carries content, because consecutive system messages are then held to the stricter placement rules as a group.